Five checks run every night against a podcast platform's show-notes feature, which is built on Claude, and two of them keep failing. The developer's habit is to open the prompt and add another paragraph of instructions whenever a check turns red. The prompt has doubled in length and the same two checks still fail.

Before editing again, she should ask whether wording can affect what each check measures. Anthropic's prompt engineering guide for Claude concentrates on success criteria that prompt engineering can control, and it cautions that a prompt change is not the best fix for every criterion or every failing eval (an eval being a test of outputs against a criterion).

She can sort the failures accordingly. Those that the prompt controls go through the techniques in "Prompting best practices". For others, such as latency or cost, choosing a different model is sometimes the easier improvement.